Before letting Claude look in his mailbox for a client's agreement, Renzo, who runs a small catering firm, has two questions. Will it read through all his other mail? And could it answer the client before he has decided what he thinks of the terms?

The contract-review skill in Anthropic's Small Business plugin addresses both in `gmail-fetch.md`, its reference file on finding contract attachments through the Gmail connector. The file gives Claude two prohibitions:

- "Do not read emails unrelated to the contract (no general inbox trawl)."
- "Do not send any reply or draft email during the review workflow."

The first rule confines Claude's reading to email about the contract, ruling out a general sweep of Renzo's inbox. The second covers drafts as well as sent replies, so under these instructions Claude writes no email to the client while the review is under way.